**Keeping context after Claude's thinking has been encrypted**

Claude can carry on with a response and keep its earlier context even when part of its extended thinking was flagged by safety systems and returned encrypted. This works because the Claude API decrypts that content when the application sends it back. An application that wants Claude to continue from the encrypted reasoning therefore returns it to the API. The content in question is the `redacted_thinking` block from the earlier response.